**Example domains in the moderation notebook**

The Claude Cookbook notebook "Content policy enforcement with Claude" works through ad-creative clearance for Northwind, a fictional media network. Two further domains, marketplace listings and community content, reuse every line of the code. All of the data is synthetic: the companies, brands, policies and creative images were made up for the guide. Its rules illustrate the pattern and do not represent real advertising or moderation requirements, so they must not be used as compliance guidance.